Extended thinking is the manual mode found on earlier Claude models, in which thinking is controlled through `budget_tokens`. It contrasts with adaptive thinking, where the Claude model decides how much to think and the effort parameter steers that choice. Claude Mythos 5, for example, uses adaptive thinking, and for that model it is always on.